**When no Claude Desktop session starts after a version minimum is deployed**

Claude Desktop has a separate copy of Claude Code that gets updates only along with Claude Desktop itself. If managed settings on the computer demand a Claude Code version newer than that copy, every Claude Desktop session fails to start until the copy reaches the minimum. The key responsible is `requiredMinimumVersion`, which is why administrators should leave it off any computer running Claude Desktop on the organization's provider.